**Why a new Claude Code cloud environment can reach package registries**

Cloud sessions in a newly created Claude Code environment can contact hosts such as pypi.org, github.com and registry.npmjs.org without any setup. Those hosts are on the default allowed domains list, and the setting that grants the list is **Limited** network access with **Allow package managers** checked, which is how new environments start. One exception applies: where the unified HIPAA configuration is applied to an organization, the reachable domains should be looked up in the network access rules for that configuration.